**When a new plugin build flunks its scan, my CI job exits right there. Anything wrong with that?**

It exits one step too early. With a pinned plugin (uploads stored but not served), each run against the Claude Enterprise Plugins API starts by recording `latest_version_id`, then uploads:

```
POST /v1/organizations/plugins/{plugin_id}/versions
```

Promotion is fine when the new version's `content_scan` is `null`, or `completed` with `pass` or `warn`. For any other result, leave the build unpromoted this run and save its version ID.

Either way, finish by setting `served_version_id` to the version you want served, even if it's already live. That resets the pin through the API. Use an ID your pipeline saved, since the plugin's current `served_version_id` might name a version saved in claude.ai.